**Is editing the agent definition enough if we set the model at session creation?**

*In one code path we pass our own model when we create a Claude Managed Agents session instead of using the agent's. I've already updated the agent definition for the migration. Done?*

One step remains. A model passed at session creation is an override, and updating the agent definition doesn't edit the value that your code sends. When you migrate models in Claude Managed Agents (beta), set the new model in that override too, together with its settings, such as `effort`, `speed` or `inference_geo`.

Search your code for every place that creates a session with a model override and change each one. Do it before the old model's retirement date, since a request that sets a retired model in a session override returns a 400 error.